# How to Share, Collect and Monitor Files with the Voltn Connector

The Voltn connector in the Claude marketplace lets a user manage sharing on the Voltn file platform by asking Claude in natural language. These steps cover a share from creation to withdrawal, using the capabilities its listing describes.

1. **Choose how to send.** Ask Claude either to create a share link or to send the file by email.
2. **Set the link's permissions.** The listing names preview only, download, password and expiration as the precise permissions available for share links.
3. **Collect files from others.** When the files need to come from a third party, ask for a deposit link, which is the connector's way of requesting files from outside people. The listed tools in this area include `create_deposit_link`, `list_deposit_links` and `request_files_by_email`.
4. **Check what happened.** Ask who viewed or downloaded a share. You can also see the full activity of a file or folder and its version history. The tool list includes `list_shares`.
5. **Extend or withdraw.** Links can be extended or revoked at any time. Two listed tools carry revocation in their names: `revoke_share` and `revoke_deposit_link`.

Each of these steps leaves a record. According to the listing, Voltn's audit trail logs every action taken through the connector, and it includes both the connector's identity and the originating IP address.